**Is this tagless session in a project?**

A transcript from the Claude Compliance API can't tell you, since its project ID field is null for every remote session. Look the session up through `GET /v1/compliance/apps/sessions/remote` and read `claude_project_id` there. Being in a project is one of several explanations for missing tags besides nobody having set any. Others include storage under a customer-managed encryption key and a Claude Enterprise organization that's ineligible for tags. Each can produce an empty `tags` object, `{}`.